Several people may post in a Slack thread while Claude Tag works on a task with one user's personal connectors. By design, Claude reads the other participants' messages as information relevant to the task and does not take them as instructions. Direction comes from one person, who can also halt the work by telling Claude in that thread to stop. That person is the owner of the personal connector.